**Why a user is asked again about a skill already approved**

Suppose a user approved a code review skill served over MCP, and the server later edits `references/checklist.md`, adds a file or deletes one. The earlier consent no longer counts, and the host has to ask again before it loads or executes anything. This happens because the MCP Skills extension ties stored consent to every file URI and digest in the skill, taken as a whole set. The rule governs what the extension calls persisted approval.